**Worked example: does a failed prefix check return an error on Claude Opus 5.5?**

Claude Opus 5.5 has preserved thinking, so the Claude API runs a prefix check on thinking blocks sent back to it: the `system` prompt, `tools`, and earlier messages must match what preceded each block originally. On this model, as on Claude Fable 5.1, Claude Sonnet 5.5, and Claude Haiku 5.5, a failing request may get a 400 error or none. A developer wants to see which one a request gets.

She starts from a saved conversation that contains a thinking block from Claude Opus 5.5. It had no system prompt, so she adds one in `system`. Editing an existing one would work equally well. The block now fails the check, since the system prompt differs from when Claude wrote it. She sends the conversation to Claude Opus 5.5 with the beta header `thinking-binding-controls-2026-08-01` and doesn't set `prefix_mismatch_behavior`.

Three responses are possible:

- A 400 error containing `bound to a different conversation` means the request was rejected.
- A 200 response with `thinking_mismatch_allowed` entries in `input_transformations` means there was no error, and each entry names a failing block that reached Claude.
- A 200 response with an empty `input_transformations` array means nothing failed and the test is uninformative. She would then confirm that the conversation holds a thinking block from that model.

Suppose she gets the 200 response with this entry:

```json
{
  "type": "thinking_mismatch_allowed",
  "path": "messages.1.content.0",
  "reason": "prefix_binding_mismatch"
}
```

That result describes her one request and guarantees nothing about the next. Her code still has to handle both the 400 error and the no-error case.